A vendor of museum audio-guide software deploys Claude Sonnet 5.5 on whichever cloud each museum already uses. One engineer hopes that switching clouds will let the app keep editing past messages freely.

The prefix check, which fails when `system`, `tools`, or an earlier message changed after Claude produced a thinking block, is listed as stable on the Claude API, Amazon Bedrock (including bedrock-runtime), Claude Platform on AWS, Claude Models on Google Cloud (Anthropic managed and Google managed), and Microsoft Foundry.

The outcome can differ by platform. Claude Sonnet 5.5 has a possible 400 error. On Amazon Bedrock, that error applies to AWS accounts that first used Claude there on or after August 31, 2026. On Google managed Claude Models on Google Cloud, the same date applies to projects. Append-only history, with updates added in new messages at the end, avoids causing failures.